`match` is an object nested in a federation rule, as shown in the example response of the Claude API's List Federation Rules endpoint (`GET /v1/organizations/federation_rules`). It contains four fields: `audience`, `claims`, `condition` and `subject_prefix`. Among them, `claims` is a map whose values are strings. With placeholder values, the object looks like this:

```json
{
  "match": {
    "audience": "audience",
    "claims": {
      "foo": "string"
    },
    "condition": "condition",
    "subject_prefix": "subject_prefix"
  }
}
```